Checks, test sessions and result assets in Checkly can be inspected by an agent, and so can status pages, incidents, account context and the root cause analysis that goes by the name Rocky. This list of inspectable items comes from the Claude marketplace page for the "Checkly" plugin (`checkly-mcp`), which credits the ability to Checkly's official MCP (Model Context Protocol) server, Checkly MCP.